When a job has several steps and touches research, documents, or the browser, it can be delegated to Claude instead of done by hand. You prepare a workspace, supply the context Claude needs, run the work in task loops, and bring in plugins for the research, document, and browser parts. The Anthropic product built around this way of handing off multi-step work is Claude Cowork.